**Async tools shipped on the Messages API, so every Claude model on every platform handles them now, yes?**

No. At the launch on December 9, 2026, support for async tools (answering a slow tool call with a `tool_result` whose `status` is `"running"` and sending the result later) depended on both the platform and the model.

On the Claude API, your code can check a specific model by looking it up in the Models API and reading this value:

```
capabilities.async_tools.supported
```

For other platforms, consult the list of platforms and models under "API support for async tools." The SDK matters as well: the types for the feature required updating to the latest SDK version, so an older install won't include them.